**Q: Where did Zero Trust come from? I assumed it was a 2010s marketing term.**

The concept is older than that. According to Anthropic's guide on Zero Trust for AI agents, its roots go back to 1994, when Stephen Paul Marsh first formalized it in his doctoral thesis at the University of Stirling. On the guide's account, then, the first formal treatment of Zero Trust was academic work. Zero Trust is the security approach that replaces perimeter-based defense with the premise of trusting nothing, verifying everything and assuming a breach has already occurred. The guide dates Marsh's thesis 26 years before NIST's 2020 publication of SP 800-207 Zero Trust Architecture.